**Q: Is it true that HubSpot's Business Systems team already has a requirements draft in hand when a project kicks off?**

That is what Jon Blackwell, HubSpot's Manager of Business Systems, reported about the Business Requirements Document (BRD): "Now, the BRD shows up to the kickoff meeting before we do." Blackwell said the team used Claude Cowork to develop custom document-formatting skills, reusable setups for a repeatable task, built specifically for how the team works. As a result, a first draft is already built by the time the team sits down for the first meeting. As the project moves forward, meeting transcripts and new inputs are added to the Cowork session, and the document evolves with them.